Several router rules in the single-agent-loop-kit support-desk example pulled against each other. Line 17 of `router.md` put orders before shipping while line 18 put shipping first for timing. Line 19, returns first even if the customer asks something else, fought cross-domain requests like golden task t11. Line 22 asked for "concise" replies while line 23 required a closing line. The "Single loop plan" of 2026-10-08 flagged all three, scheduled "MUST NEVER answer yourself" for removal at the first fold, and labelled "Think step by step" in the router and returns prompts as old scaffolding.